# A Conversation About What to Call a Database Skill

Priya and Tomás were adding an Agent Skill for database work and had to fill in the `name` field at the top of its `SKILL.md`, the file that defines the Skill for Claude.

**Tomás:** It is mostly small database chores. Can we call it `utils`?

**Priya:** Anthropic's authoring guidance calls that vague, along with `helper` and `tools`. And `data` is no better, because it counts as overly generic, like `documents` and `files`.

**Tomás:** Then `claude-tools-for-databases`.

**Priya:** That contains `claude`, a reserved word. A name like `anthropic-helper` fails for the same reason with `anthropic`.

**Tomás:** What about `Manage Databases`?

**Priya:** The field takes lowercase letters, numbers and hyphens and nothing else, so the capitals and the space have to go. I propose `managing-databases`.

**Tomás:** Why the -ing?

**Priya:** That is gerund form, a verb plus -ing, and it is the suggested style since it describes the activity or capability clearly. Two other styles are acceptable. One is a noun phrase like `spreadsheet-analysis` or `pdf-processing`, and the other is an action-oriented name like `analyze-spreadsheets` or `process-pdfs`.

**Tomás:** So `manage-databases` would be allowed.

**Priya:** On its own, yes. Our collection already has `testing-code` and `writing-documentation`, though, and mixing patterns within one collection is something to avoid. With a single pattern we can refer to Skills easily in documentation and conversation, tell what one does from its name, organize and search a long list, and keep the library professional and cohesive.

They entered `name: managing-databases`.